Two accountants using the same caching proxy report an odd symptom: one of them sees the other's list of templates. Ilya, who wrote the proxy, stores each Model Context Protocol (MCP) server's reply once and hands it to whoever asks next.

The replies carry a marker that his proxy ignores. Under MCP specification 2026-07-28, a `prompts/list` result includes `cacheScope`, which gives the intended scope of the cached response, and this server sends:

```json
"cacheScope": "private"
```

A `"private"` response MAY be cached and reused only within the same authorization context. Caches MUST NOT be shared across authorization contexts; a different access token, for example, requires a different cache. Ilya does not have to turn caching off. He has to keep a separate cache for each authorization context, so that the two accountants' tokens never resolve to the same stored entry.